Someone who meets a Claude Code runtime error in the Desktop app or in a cloud session can use the same recovery command that works in the CLI, because one Claude Code CLI sits underneath all three. That carry-over does not hold for messages that come from the program that launches Claude Code instead of from Claude Code. Those messages form a separate category called wrapper and IDE errors.